# Questions admins ask about the Claude Enterprise plan

**Do people have to upload files before Claude can use company material?**
Manual uploads are not needed for content in connected tools. The Claude Enterprise plan includes connectors for Slack, Microsoft 365, GitHub, Google Calendar, Gmail, and Google Drive. Through them, Claude searches and retrieves context from the documents, emails, calendars, and team communications that already exist there.

**Will members run into a usage cap?**
That depends on the plan type. A usage-based Enterprise plan, such as one using the single Enterprise seat, sets no limit per plan or per seat and includes no token allowance, because billing follows actual consumption. Organizations on a seat-based Enterprise plan with Standard and Premium seats are subject to usage limits.

**How can we see whether teams are adopting Claude?**
The Analytics API, which comes with Enterprise, lets software retrieve engagement and adoption metrics for the organization in aggregated form.

**Can we supply our own encryption key?**
Yes, through customer-managed encryption keys. The organization creates the key in its own cloud provider and controls it. Anthropic then uses that key to protect the team's chats, projects, and files in Claude.

**Where is HIPAA-readiness switched on?**
It is handled in organization settings, where eligible organizations on the Enterprise plan can enable a HIPAA-ready configuration and accept a BAA (business associate agreement). Eligibility is a condition, so the option is not open to every Enterprise organization.